**Can I join the attester from a Compliance API Security posture response to the matching attestation activity, and then to an actual human name?**

Yes, through `user_id`. The `attested_by` object has a `type` that is always `user_actor` and a `user_id` that starts with `user_`. That ID is identical to the `user_id` of the `actor` on the attestation activity, so it works as a join key between the two.

The object itself carries no name and no email address. For those, call List organization users, which gives both for each current member of the organization. Someone who is no longer a member falls outside that coverage. Remember also that `attested_by` is filled only for keys holding `read:org_audit`, or `read:compliance_org_data` plus `read:compliance_user_data`.